**`server-side-fallback` beta: when history requires it**

A `server-side-fallback` beta becomes necessary when a Claude API request arrives with `fallback` blocks in its conversation history. Those blocks mark points where one model handed over to another. The client-side refusal fallback middleware (beta) deletes them before sending, but an SDK client that has no such middleware transmits them as they are. The Rust SDK and the `ant` CLI are examples, as neither offers the middleware.